A nonprofit's lawyer is writing to a longtime caterer she hopes to keep working with, and she is only fairly sure of the date the deposit was paid. Two items in the pre-draft gate of the `demand-draft` skill address her situation. The skill belongs to the litigation-legal plugin in Anthropic's claude-for-legal repository, and the gate is its checklist before drafting. Item 6, tone posture, shows what the intake recorded, one of relationship-preserving, measured or scorched-earth, and asks her to confirm it, because it will drive verb choice, framing and consequence language. Item 7, factual accuracy, says: "Every fact in the draft must be verified. Not "probably true" — verified." Facts not yet verified are to be listed, so her uncertain deposit date goes on that list and is flagged inline as `[VERIFY: ___]`.